Plugins connect mid-chat in a music-production helper built on Claude Fable 5.2, so its tool list grows during a session. The team is about to rework that, already owns a scored eval, and needs a plan for showing what the rework changes.

A growing tool list breaks preserved thinking, the Claude API check that ties each `thinking` block to the system prompt, tools and messages that produced it. Because an eval exists, the three-arm protocol applies, an A/B/C experiment on one frozen set of inputs:

- Arm 1: the current harness, using the eval's existing score, provided those runs got no 400s from the check.
- Arm 2: the current harness with `drop_block`, which drops mismatched reasoning instead of failing the request.
- Arm 3: the fixed harness, also with `drop_block`.

Set `drop_block` in the eval runner's configuration, never in production code.